**`/effort` and thinking cost in Claude Code**

The `/effort` command in Claude Code changes the effort level, and lowering it reduces what you spend on extended thinking, whose tokens are billed as output tokens. The same level can be lowered from `/model`. This suits simpler tasks. Claude Code also offers a way to turn thinking off in `/config`, but only some models and providers allow that, so check whether yours does first.

```text
/effort
```